Every night a cron job behind a chess-coaching app rewrites each student's long conversation into a shorter one. It fails whenever a student studies all afternoon and the history balloons before the job runs. The developer wants the shortening to happen at the moment it is needed.

Threshold compaction, in beta on the Claude Messages API, does the work inside an ordinary request. The developer sets a token threshold on the calls the app already makes. When input tokens reach it, the API summarizes older context partway through that same request, places the summary in a `compaction` block, and continues the response using the compacted context. No separate summarizing call or scheduled job is required.

To enable it, send the beta header `compact-2026-01-12` and add `{"type": "compact_20260112"}` to `context_management.edits`. The threshold defaults to 150,000 input tokens.